Each Covered Model, meaning a Claude model that Anthropic has designated for additional safeguards, has a designation date. Claude Mythos 5.2 and Claude Fable 5.2 have the date November 9, 2026. For Claude Mythos 5.1 and Claude Fable 5.1 the date is August 31, 2026. Claude Mythos 5 and Claude Fable 5 have the earliest date of the six, June 9, 2026.